`voice:pushToTalk`, the action that triggers voice dictation in the Claude Code CLI, takes one key at a time. Binding a custom key replaces the default `Space` binding; it does not create a second trigger. This `~/.claude/keybindings.json` content moves dictation to `meta+k`:

```json
{
  "bindings": [
    {
      "context": "Chat",
      "bindings": {
        "meta+k": "voice:pushToTalk",
        "space": null
      }
    }
  ]
}
```

The `"space": null` entry is there for clarity only. Leaving it out produces the same behavior.